# Operator briefing: Claude apps gateway changes in Claude Code 2.1.319

**Audience:** people who run the Claude apps gateway, through which developers can sign in to Claude Code and have spend limits applied.

**Budgets.** A developer can belong to several groups, each with a pooled group budget. Release 2.1.319 added two settings, `admin.pooled_conflict_rule` and `admin.pooled_priority_order`, that decide which of those budgets pays first.

**Limit error.** The error shown at a spend limit was reworded in this release to read "spend limit reached · resets Dec 1", with the text of `admin.blocked_message` after it if an operator has set one.

**Sign-in message.** The new `login_notice` setting is optional. It displays a message written by the operator in two places: the gateway's browser verification page and the sign-in screen of Claude Code.

**Logging.** Some log collectors read the log level from a field. For them, this setting makes operational log lines JSON carrying `severity`, `time` and `message`:

```bash
CLAUDE_GATEWAY_LOG_FORMAT=json
```

Warnings about a failed upstream call also became more precise. Each one now names the upstream, where it previously named only the provider.

**Warnings at start.** Two kinds were added, and both concern policies:

- Start-up warnings flag policies that have no `desktopHome` and rely on `coworkTabEnabled: false` or `chatSessionRetentionDays`. They were added ahead of Claude Desktop's November 10 change.
- A boot warning covers a case in which one policy lists a custom model id by name and another policy's `availableModels` also allows that id.